An administrator may set `OTEL_EXPORTER_OTLP_ENDPOINT`, even in Claude Code's managed settings, and find that some terminal sessions keep sending OpenTelemetry data to a different collector. This happens with sessions that take their collector from the Enterprise Admin Console, and they disregard protocol and gRPC certificate variables as well. Redirecting them means changing the console itself: open **Telemetry & updates** and update **OTLP endpoint**.